**Q: Most of my input tokens are prompt cache hits. Claude Opus 5.6 has half the input price of Claude Mythos 5.2, so its cache reads are half too?**

No, they come out equal, because the cache read percentage differs by model. Claude Mythos 5.2 charges 2.5% of its $8 base input price, which is $0.20 per million tokens. Claude Opus 5.6 charges 5% of $4, which is also $0.20.

The percentages of base input price fall into three groups:

- **2.5%:** Claude Fable 5.2, Claude Mythos 5.2, Claude Fable 5.1, Claude Mythos 5.1
- **5%:** Claude Opus 5.6, Claude Opus 5.5, Claude Sonnet 5.6, Claude Sonnet 5.5
- **10%:** models without one of these reduced rates

Uncached input and output still cost twice as much on Mythos 5.2 as on Opus 5.6.